**The `evaluated_permission` check before a manual tool result (Go SDK, beta Managed Agents)**

Each `agent.custom_tool_use` event in Claude Managed Agents carries `evaluated_permission`, and a Go client that answers custom tool calls by hand reads it before doing anything else. A custom tool is one that the client application executes itself. When the value is `ask`, the client confirms the call first and runs the tool afterward. When the value is `deny`, the client leaves the call alone entirely: it does not execute the tool, and it does not send a result for that call.